A physician reviewer reads a draft recommendation and disagrees with it. He wants to know whether he can change the outcome, and what paperwork follows either way.

He can, in the second stage of the Prior Authorization Review Skill (anthropics/healthcare repository), called Decision & Notification. This subskill first loads the assessment produced by Subskill 1, Intake & Assessment. It then confirms the recommendation or allows an override. The skill's README says users may accept, reject or override any recommendation with documented justification, because the recommendations are drafts and the payer is fully responsible for final decisions.

What comes next depends on the outcome. If the request is approved, the subskill generates an authorization number; if it is denied, it generates a denial rationale. It then creates the provider notification letter and documents a complete audit trail, with the final decision saved in `waypoints/decision.json`.